An agent works through a long task in the Claude Managed Agents beta under a cap of `"300"` cents, which is $3. Partway along, its running list cost hits that figure. The session pauses, stops making new model requests, and goes idle. A developer who wants to confirm that the budget caused the pause can check the stop reason, which in this case is `budget_reached`.